Requests fail immediately on any MCP tunnel install in Claude Enterprise that still uses a revoked certificate authority (CA), until an Owner adds it again or you replace it. During a switch to a CA that setup added, leave every CA unrevoked in either of two situations. One is that verifying the stored server certificate against the stored CA prints something other than `OK`. The other is that an Owner finds the install's printed fingerprint differs from the CA that setup added. Those two gates are the `openssl verify` check (OpenSSL 3) and the CA fingerprint comparison.